**Q: Hi! Our inventory script hit a 404 on a project text document via the Compliance API. How do I check it's really gone, and can I at least recover its title?**

Start with the project's current attachments:

```text
GET /v1/compliance/apps/projects/{project_id}/attachments
```

If your `claude_proj_doc_...` document isn't in that list, it was deleted.

Some metadata is still available. Find the `claude_project_document_uploaded` activity record for the document in the Activity Feed. It shows who uploaded the document, when the upload happened, and which project received it. The title is the part you can't get back this way, because the activity record doesn't include the document's name.